Access Transparency was just turned on for an eligible Claude Platform organization, no event has been recorded yet, and every log request comes back `404`. This is normal behavior. Creation of the organization's signed, append-only event record waits for the first Access Transparency event recorded after enablement, and later events are added to it one by one. The record in question is the transparency log, a beta feature that customers read through the Compliance API.